Whether an organization can list a Plugin's shares through the Claude API depends on what kind of organization it is. It must be a Claude Enterprise organization, and it must not have HIPAA readiness enabled. An organization on Claude Platform, also called a Claude Console organization, has no access. These conditions cover the whole Plugins API, so they apply to List Plugin Shares, the call made with `GET /v1/organizations/plugins/{plugin_id}/shares`.